The Conquest MCP Server is a plugin listed in the Claude marketplace that connects Conquest to Claude. Its listing describes it as "Conquest's verifiable AI financial advice engine in Claude" and names three uses: creating plans, reviewing client goals and applying SAM strategies. SAM stands for Strategic Advice Manager®, which is Conquest's AI expert system. The listing presents these tasks as available "right where you work."